HIPAA eligibility does not extend to the Claude Messages API option that explains why a cached prompt prefix stopped matching. Its zero data retention (ZDR) status is better but conditional: it counts as eligible with a qualification, and Covered Models are subject to restrictions. For a short time the API retains hashes and estimated token counts describing the request, known as a fingerprint, because the following request has to be checked against something. The option in question is cache diagnostics, switched on by sending a `diagnostics` object to `/v1/messages`.